Before blaming a workflow's code for a failed run in Claude Managed Agents (beta), consider that several causes share one error type. Failing code is one of them. Breaking a workflow rule other than a limit is another. The third is a thread failing, or failing to be created, where the dynamic workflow allows that to end the run, and a broken dependency such as credentials can lie behind it. Each of these ends the run with `result.error.type` set to `program_error` on `workflow_run.status_ended`, and that value doesn't separate a code fault from a dependency fault.